Deepgram found that its constraint moved to validation once code generation became cheap, according to Anthropic's case study of the speech-model company's rebuild on Claude. Its response was to write more tests, not fewer. The case study also reported a change in the engineering job itself, which shifted from writing code to defining behavior and reviewing results.